**Checking my message order for async tools**

*Before I write the loop: in what sequence do the roles and blocks appear when Claude waits on a slow tool through the Messages API?*

There are five messages. Take a request with `"model": "claude-opus-5-6"`, `"max_tokens": 16000`, and `tools` holding a custom `run_tests` tool plus `{ "type": "wait_20261101", "name": "wait" }`:

1. `user`: the task.
2. `assistant`: a `tool_use` of `run_tests`.
3. `user`: a `tool_result` with `status: "running"`.
4. `assistant`: text plus a `tool_use` of `wait`.
5. `user`: `tool_result` blocks for `wait` and for `run_tests`.

At step 4, `claude-opus-5-6` may instead call other tools or end its turn, so handle those cases too. Write the loop yourself, because the SDK's tool runner doesn't support async tools. No beta header is required.